**What exactly is a "beta header"?**

*Total beginner. I keep seeing strings like `computer-use-2025-11-24` next to Claude's computer use tool and don't know what they're for.*

A beta header is a value sent with a request to gain access to experimental features and new model capabilities before they become part of the standard Claude API. The computer use tool, which gives Claude screenshot, mouse and keyboard control of a desktop, has two of them. `computer-use-2025-11-24` is required for Claude Opus 4.7, Opus 4.6, Opus 4.5 and Sonnet 4.6, while `computer-use-2025-01-24` is required for Claude Haiku 4.5. Those are the models on which computer use is in beta rather than generally available, so the header is what unlocks the tool for them.